# Design Note: Binding MCP Client Credentials to an Authorization Server

**Context.** An MCP server's protected resource metadata indicates which authorization server to use, and updated metadata can indicate a different one. This note sets out how a Model Context Protocol (MCP) client behaves at that point under revision `2026-07-28`. The behavior depends on where the client's ID came from.

**Storage rule.** Two kinds of credentials are bound to their issuer: pre-registered credentials, and credentials that the client obtained through Dynamic Client Registration (deprecated as of `2026-07-28`) and then persisted. Clients MUST associate both kinds with the specific authorization server that issued them. The key for that association is the authorization server's `issuer` identifier.

**When the authorization server changes.** For those two kinds, credentials from a different authorization server MUST NOT be reused, and the client MUST re-register with the new authorization server.

**Pre-registered credentials.** These are inherently specific to one authorization server. If the server named in protected resource metadata no longer matches the one they were registered with, the client SHOULD raise an error instead of silently attempting the mismatched credentials.

**Client ID Metadata Documents.** A client ID of this kind is a self-hosted HTTPS URL such as `https://app.example.com/oauth/client-metadata.json`, pointing to a JSON document of client metadata. The authorization server resolves the URL on demand, so the same ID is portable across authorization servers.

| Origin of the client ID | Bound to an `issuer` | Re-registration after a change |
|---|---|---|
| Pre-registration | Yes | Required |
| Dynamic Client Registration, persisted | Yes | Required |
| Client ID Metadata Document | No, portable | Not needed |